To retrieve what an Artifact currently contains through Anthropic's Compliance API, a client makes one GET request and reads the streamed response body. The content comes in chunks without a `Content-Length` header, so that header cannot tell the client how large the download will be. The request that does this is `GET /v1/compliance/apps/code/artifacts/{artifact_id}/content`, and the endpoint's name is Download Code Artifact Content.